**`unstable_v2_createSession()`**

`unstable_v2_createSession()` creates a new session for multi-turn conversations in the V2 session API of the TypeScript Agent SDK. Its single argument is an options object containing a `model` string, with additional options supported, and it returns an `SDKSession`, the object used to send messages and stream responses.

```typescript
function unstable_v2_createSession(options: {
  model: string;
  // Additional options supported
}): SDKSession;
```

The function is available through Agent SDK 0.2.x and was removed in 0.3.142. On later versions, multi-turn conversations pass an `AsyncIterable<SDKUserMessage>` to `query()`.